**Getting a reviewer without your session's history in Claude Code**

A long Claude Code session carries everything it has read and decided, which is exactly the history you don't want in someone checking the work. Before committing, you want a second opinion that starts fresh, lists the problems it sees, and leaves your files untouched until you request edits. Claude Code supplies that reviewer through this command:

```
/code-review
```